The HIPAA status of Claude's PDF support is eligible, with `/v1/messages` as the applicable endpoint. That status covers PDFs sent inline through the Messages API, such as a `document` block whose source holds base64 data. It does not extend to PDFs sent through the Files API, where the file is uploaded first and a message later refers to it by `file_id`.